A tutoring app on Claude Managed Agents has a settings switch labelled "let the tutor reply while it's grading." The developer hoped that flipping it would change the student's current session, and planned to send an empty value whenever the switch is off.

Neither plan works with `async_tools`, the session field that lets the agent keep working and answer messages while tool calls run. The setting is create-only: no session update turns async tools on or off. The switch can affect only sessions created afterwards.

For the off position, omit the field, which means `{"type": "disabled"}`. Passing `null` returns a 400 error, so the code must drop the key when the switch is off. For the on position, send `async_tools={"type": "enabled"}` in the Python SDK's `client.beta.sessions.create` call, with a model that supports async tools.